**Archive Environment with curl on the Claude API (beta)**

Archive Environment can be called on api.anthropic.com with the curl command below. `$ENVIRONMENT_ID` holds the ID of the environment to archive, and `$ANTHROPIC_API_KEY` is sent as a Bearer token in the `Authorization` header. The request is a POST with no body and a `Content-Length: 0` header. After archiving, the environment cannot be used to create new sessions.

```bash
curl https://api.anthropic.com/v1/environments/$ENVIRONMENT_ID/archive \
    -X POST \
    -H 'Content-Length: 0' \
    -H 'anthropic-version: 2026-10-21' \
    -H 'anthropic-beta: managed-agents-2026-04-01' \
    -H "Authorization: Bearer $ANTHROPIC_API_KEY"
```